**Consent and access-grant tools on an MCP server**

Some Model Context Protocol (MCP) tools exist to record that someone said yes, for example a tool that grants access to a protected resource. If Claude Code approved such a call automatically, the action would go through without any person having agreed to it. A server author can prevent that for the one tool while leaving the remaining tools on the server under their usual permission handling. The way to do so is to set `_meta["anthropic/requiresUserInteraction"]` to `true` in that tool's `tools/list` entry.